When a C++ client on the Zoom Video SDK for Linux has to turn on its own audio, camera or screen share, it asks the SDK object for the matching feature controller. Audio starts with `startAudio()` and is muted with `muteAudio(true)`, video runs between `startVideo()` and `stopVideo()`, and sharing runs between `startShare()` and `stopShare()`. These controllers are called helpers, and they come from `getAudioHelper()`, `getVideoHelper()` and `getShareHelper()` respectively.

```cpp
IZoomVideoSDK* video_sdk_obj = CreateZoomVideoSDKObj();

IZoomVideoSDKVideoHelper* video = video_sdk_obj->getVideoHelper();
video->startVideo();   // starts YOUR camera
video->stopVideo();

video_sdk_obj->getAudioHelper()->startAudio();
video_sdk_obj->getShareHelper()->startShare();
```